Scores dip, or the business process shifts, and the Skill's owner prepares a revision. That revision waits until the complete evaluation suite passes before it is promoted. If update after update still fails, if the evaluations fail consistently, or if the process no longer exists, the Skill should be deprecated. Enterprises make these choices in the iterate or deprecate stage of managing Agent Skills for Claude.